**Q: What's all the detail after Claude Code's "API returned an empty or malformed response" line? My colleague's older install doesn't show it.**

Before v2.1.234, the message ended after `intercepting the request`. Later versions add two parts.

The `Response:` clause describes what came back: the content type, the kind of body (such as `body is an HTML page` or `empty body`), its size in bytes, and whether an Anthropic request id was present. It also lists a recognizable server such as `nginx` or `cloudflare`, and intermediary headers such as `cf-ray` or `via`, when they appear.

A further sentence names the failed streaming request's id and the failure that triggered the non-streaming retry. If a stream had opened, it reports how many events arrived and, if any did, how long the stream had been silent.